The Claude Cookbook guide "Latency Optimization on the Claude API," published November 2, 2026, has you define targets before changing any setting. An agent configuration wins only when it is both accurate and fast, so the guide fixes an accuracy bar and a latency goal first and judges every later change against them. Several latency levers trade capability or cost for speed, which is why the bar matters. The numbers that the guide uses belong to its fictional insurer, Acme. Your own goal configuration depends on your product, your users, and how many errors you can tolerate.